`beeline-migration` is a skill in the Honeycomb plugin from the Claude plugin marketplace. It covers migrating from Honeycomb Beelines to OpenTelemetry, and its description marks Beelines as End of Life. Trigger phrases for the skill include "migrate from Beelines", "migrate to OTel" and "replace Beelines", where OTel is short for OpenTelemetry.